**Review comments on a rollout plan for the Microsoft 365 connector for Claude**

The plan below covers work accounts on a Claude Enterprise plan.

> *Change the Conditional Access device policy to "require a compliant device or multi-factor authentication" so blocked members can get through.*

Remove this. Conditional Access is Microsoft Entra's policy check on sign-ins, and the connection carries the device record from when a member connected. In Anthropic's testing, the MFA proof carries through the stored connection in the same way. The policy can end up satisfied for every member, and the device requirement then does nothing reliable. A blocked member (AADSTS53000) should reconnect from a device that meets the policy, in a browser signed in to the organization.

> *Ask members not to link their work account to Claude accounts outside the organization.*

A setting enforces this: turn on "Restrict verified-domain connectors to your enterprise."

> *Members will re-enter passwords hourly.*

They won't. Access tokens typically expire within 60-90 minutes, but they refresh automatically. Re-authentication comes when a refresh token expires, by default after 90 days of inactivity, and a token lifetime policy in Microsoft Entra ID can customize that. The connector doesn't see or store passwords. Add that admins or users can revoke access anytime in Microsoft Entra ID.

> *Turn off "File downloads from connectors" and leave Cowork in the cloud off, so Claude can't save files.*

Neither step guarantees that. Saving copies is rolling out gradually and isn't available to every organization. Where it is available, Claude can save a copy with that setting off. Cowork in the cloud is already off by default on Enterprise plans, and Claude can still save to another cloud environment or the computer where it's running.